**Briefing: what the bootstrap command tells Claude to do when scaffolding**

The claude-for-msft-365-install plugin is admin tooling for configuring the Claude Office add-in to call an organization's own cloud. Its `/claude-for-msft-365-install:bootstrap` command covers the bootstrap endpoint, a hosted HTTPS handler that returns per-user config, and it instructs Claude on how to help build one.

An administrator who wants something to copy is pointed to `examples/python-bootstrap/`, a runnable reference written in Python with FastAPI. It applies RBAC, meaning role-based access control, to `skills` and `mcp_servers`. An administrator who wants a handler built gets one written by Claude, after some questions.

The first question is about hosting, with Lambda + API Gateway, Cloud Function and plain Express named as options alongside anything else. The second is where per-user config lives. Keeping it inline in the handler is acceptable for a pilot, and the alternative is reading it from a store.

Claude is told not to guess how users map to config, because that lookup is the customer's business logic. It asks what their source of truth is, whether DynamoDB, Postgres, a YAML file or whatever they have, and leaves a clear marker where the real work goes. The marker refers to `oid`, the user's stable object ID in the Entra token:

```js
// TODO: look up config for oid
```

The finished handler should also respond sparsely, sending only keys that differ from manifest defaults. A user with no differences can receive `{}`, which is valid and means the org-wide config applies.